**Network secrets and the network access level**

A network secret, which is an API key or token stored on a Claude Code cloud environment, also opens a route to the hosts listed on it. Sessions can reach those hosts even when the environment's network access level, such as **Limited**, wouldn't otherwise allow them. Two exceptions apply. Hosts that never get a secret, such as `api.anthropic.com` or `pypi.org`, aren't opened this way. And with the unified HIPAA configuration applied, an Owner has to allow the host first.